**`max_iterations` on a deployment's defined outcome**

`initial_events.user_define_outcome.max_iterations` is a read-only number in the `anthropic_beta_deployment` data source of the Anthropic Terraform provider. It gives the number of eval→revision cycles before giving up. The default is 3 and the maximum is 20. Its sibling attributes are `description`, the task specification, and `rubric`, which says how to grade the outcome.

```text
initial_events.user_define_outcome.max_iterations   (Number)
```